A feature comparison in which the author's own product wins every time loses credibility, which is why it should admit plainly where rivals are ahead. Such comparisons also go out of date quickly and therefore need regular updating. Both cautions, on honesty and on staleness, are among the tips for feature comparison in the competitive-brief skill, which belongs to Anthropic's product-management plugin.